A product strategist has budget for one AI project in a long health program and must choose which stage to tackle. Wondr Health faced a similar choice with its weight management program and began with onboarding. Participants arrive at launch asking what they signed up for and how it will help them. Those who don't find their footing early can drop off before the program has a chance to work. Anthropic's case study counts three losses when that happens: the participant's health, the employer paying for the benefit, and Wondr's retention. Coach workload was also part of the challenge. Wondr's coaches were stretched thin answering high-volume, repetitive questions, and they had to analyze data across systems to understand a single participant's situation. Wondr's answer was Wonda, a Claude-powered coaching layer built with the engineering firm Blank Metal.